A hardware startup's firmware-support agent is supposed to turn crash reports into Linear issues. The developer knows where Linear's tool server lives but is unsure how the agent gets permission to use what it offers.

Claude Managed Agents handles this through MCP (Model Context Protocol), where access is granted per server. Two pieces go in the agent definition. The `mcp_servers` array declares the server, and an `mcp_toolset` entry in `tools` gives the agent that server's tools:

```json
{
  "mcp_servers": [
    { "type": "url", "name": "linear", "url": "https://mcp.linear.app/mcp" }
  ],
  "tools": [
    { "type": "mcp_toolset", "mcp_server_name": "linear" }
  ]
}
```

The two are linked by name: `mcp_server_name` repeats the server's `name`, here `linear`. Anthropic's orchestration layer runs MCP tools, so the startup's code does not execute these calls. Neither piece carries authentication. OAuth credentials come from a vault attached with `vault_ids` when the session is created.